Forcing a tool call does not work on every Claude model reached through Anthropic's OpenAI SDK compatibility layer. Some models respond with a 400 error when a request demands a call, whether by the value `"required"` or by naming a particular function. Switching to `"auto"` is the remedy there. The request field that holds these values is `tool_choice`, which has only limited support for this reason.